**Marketplace tiers for Claude Code plugins**

Official, community, and third-party are the three tiers of Claude Code plugin marketplaces, and a marketplace's name determines its tier. Claude Code accepts the official and community names for marketplaces sourced from `github.com/anthropics/` repositories. Every other marketplace is third-party, which includes one that a coworker or your own organization publishes. To print the source each marketplace was added from, run this in your shell:

```bash
claude plugin marketplace list
```